`resources`, the session argument in the Anthropic PHP SDK for Claude Managed Agents (beta), is a list, so it accepts several `github_repository` entries at once. Each entry mounts one GitHub repository and has an `authorization_token` field of its own. The token value may be the same across entries, as it is for the frontend and backend repositories here.

```php
$resources = [
    [
        'type' => 'github_repository',
        'url' => 'https://github.com/org/frontend',
        'mount_path' => '/workspace/frontend',
        'authorization_token' => 'ghp_your_github_token',
    ],
    [
        'type' => 'github_repository',
        'url' => 'https://github.com/org/backend',
        'mount_path' => '/workspace/backend',
        'authorization_token' => 'ghp_your_github_token',
    ],
];
```